**What a `limited` environment checks about MCP hosts**

A `limited` environment in Claude Managed Agents (beta) compares declared MCP servers with its `allowed_hosts` when a session is created. The check spans the session's agent plus every agent named in `subagents.predefined_agents` or `workflows.predefined_agents`, lists that belong to the `multiagent_20261001` type (not available on Amazon Bedrock). If one of those agents declares a server whose host is missing from `allowed_hosts`, session creation fails with a 400 error. The check is skipped when `allow_mcp_servers` is `true` in the environment's networking.